**Q: What fields do I get on a participant in the Zoom Video SDK for Web? I want to show names and mic status.**

Call `client.getAllUser()` on the SDK client. Each participant object that it returns in the Zoom Video SDK for Web has these properties:

| Property | Meaning |
|---|---|
| `userId` | The unique user ID |
| `displayName` | The user's display name |
| `bVideoOn` | A boolean for whether video is enabled |
| `muted` | A boolean for whether audio is muted |
| `audio` | One of `''`, `'computer'` or `'phone'` |

For your case, `displayName` supplies the name and `muted` supplies the mic status. The `userId` value is the one you pass to `stream.attachVideo()` and `stream.detachVideo()`.